# Moving from Legacy ZDR to EFS with your own bucket

An organization with Legacy Zero Data Retention (ZDR) has two Admin API routes to customer-owned storage, the Enterprise Frontier Safeguards (EFS, beta) feature that keeps Sealed Safety Data in your own Amazon S3 bucket.

**Route 1: attach to an existing workspace.** The attach moves the workspace to EFS. Normally, Sealed Safety Data might go to Anthropic-managed storage while such a change is pending, and the bucket might show nothing new. On Claude Platform, an existing Legacy ZDR workspace that gets its first bucket is an exception: until the change takes effect, Anthropic retains no more of its data than it did on Legacy ZDR. If the request fails and the `message` says that the workspace can't move to your own storage, take route 2.

**Route 2: create a workspace with the bucket attached.** Put the `inference_data_privacy` settings of an attach request into a Create Workspace request. The workspace uses EFS despite the organization's Legacy ZDR, but the attach is still delayed, and the exception above covers existing workspaces only.

Route 2 can fail with `grant_required`, because an approval that Anthropic gave for specific workspaces doesn't extend to a new one. No workspace is created. With Legacy ZDR, the next step is to contact your Anthropic account team. The other remedy (create the workspace without a bucket, have the account team get it approved, then attach) is for organizations without Legacy ZDR.

On either route, send test requests without sensitive data until new objects land under `slab/` or `safeguards-data/slab/`, and keep doing so for another 10 minutes, since Anthropic's servers adopt the change at different moments. If another workspace already uses the bucket, those objects confirm nothing, so ask your account team before sending real traffic.